**A personal account inside a work document**

Simone, an analyst at a travel company, pays for her own Claude plan. In Word at work she selects "Log in" in the Claude add-in and authorizes her personal account out of habit. Her admin believed this couldn't happen because sign-in from the add-in was still off in the Enterprise Admin Console.

That switch doesn't prevent it. A member who selects "Log in" in the Claude for Microsoft 365 add-in can sign in with another paid Claude account or organization, whether sign-in is on or off. With a personal plan like Simone's, the add-in sends prompts and document content to Anthropic, and the organization's console settings don't apply.

Tenant restrictions are the way to block personal plans and organizations that the admin doesn't allow. They need a proxy with TLS inspection and cover only traffic through that proxy.